**A 400 after adding customer IDs on Amazon Bedrock**

Shared middleware at an event-ticketing platform now adds each venue's customer ID to every Claude request sent through Amazon Bedrock. Some calls succeed, and others have begun failing with HTTP 400.

The ID comes from a user profile, the `uprof_` record that attributes requests to an end customer. On Amazon Bedrock it travels as a top-level `user_profile_id` field in the request body, in place of the `anthropic-user-profile-id` header used on the Claude API. Only some Bedrock models and endpoints take the field, and elsewhere it can return a 400, so the middleware should add it only where it is accepted.

Bedrock has no `/v1/user_profiles` endpoints. Create the profiles in a Claude API organization or one on Claude Platform on AWS, and link the AWS account to it before sending an ID. A successful Bedrock response doesn't confirm that the ID matches a profile.